**The three arms and the task that separates them**

The Claude Cookbook notebook "Multi-agent teams under latency pressure and budgets" defines three arms, or variants, for a lead-and-helpers Claude team: no clock at all, a shared clock plus a time-matters sentence (latency pressure), and a shared clock carrying a time target (latency budget). To tell them apart, test on work where thoroughness and speed pull against each other. A task with nothing to trade looks the same in every arm. The notebook's default model is `claude-fable-5-1`, and the approach is not fully tested on Claude Opus 5 and earlier.